**Briefing: Indeed in the Claude marketplace**

The Claude marketplace on claude.com carries a listing for Indeed, found at claude.com/marketplace/plugins/indeed. Its one-line summary reads "Search for jobs on Indeed", and the page has an "Add to Claude" link, which opens in a new tab. What the listing offers is an integration: a connection that, once added, lets Claude work with Indeed's job information during a conversation.

Three capabilities are described. Claude can search for job listings and retrieve them. It can access the detailed description of a job along with that job's requirements. It can also provide users with direct links to jobs.

The listing gives its own account of why this is useful. It says that the integration streamlines the job search process "by bringing Indeed's extensive job database and company information directly into Claude conversations". Two kinds of material are therefore said to arrive in the conversation, the job database and information about companies. The listing names three activities that this material supports: career exploration, job searching and employment research. The claim about a streamlined search, and the word "extensive" for the database, are the listing's own characterization of the Indeed integration.